**Scribe fast mode**

Fast mode is one of the variants of Zoom AI Services Scribe described in the Scribe Transcription Pipeline use case of the partner-built Zoom plugin for Claude. It is meant for one short file in cases where an immediate response is needed. Requests in this mode go to the following endpoint:

```text
POST /aiservices/scribe/transcribe
```

Long recordings or many files are handled by batch mode instead.